On Omar's team, a settings file fixes how Claude Code handles permissions at startup through its `defaultMode` value. Omar, who has just joined, wants today's session to begin differently while he explores the codebase, and he'd rather not edit a file that everyone shares.

The `--permission-mode` flag starts a Claude Code session in the permission mode he names, and it overrides `defaultMode` from settings files:

```bash
claude --permission-mode plan
```

The accepted values are `default`, `acceptEdits`, `plan`, `auto`, `dontAsk`, and `bypassPermissions`. There is also `manual`, which is an alias for `default`, so these two commands begin in the same mode:

```bash
claude --permission-mode default
claude --permission-mode manual
```

Omar gets his chosen starting mode and the team's settings file stays untouched.